**Why Claude Code stops although a Console sign-in is saved**

Claude Code may stop working even though a saved Console sign-in exists on the machine. Starting with version 2.1.340 (December 8, 2026), it usually no longer carried on under that saved sign-in in one particular situation, and halted instead. The situation is the expiry of the user's Team or Enterprise login.